Marcus, who handles tooling for an in-house growth team, is documenting a new Claude setup and needs to list which services a marketing plugin talks to and at which addresses.

HireOtto Marketing Skills includes four connectors, each pointing to its own HireOtto host:

| Connector | Connects to |
|---|---|
| Hireotto Ga4 | ga4.hireotto.com |
| Hireotto Google Ads | googleads.hireotto.com |
| Hireotto Linkedin Ads | linkedinads.hireotto.com |
| Hireotto Tag Manager | tagmanager.hireotto.com |

These are HireOtto's hosted MCP connectors, the route by which the plugin's skills reach live authorized data. Marcus can record them one per platform: GA4 analytics at ga4.hireotto.com, Google Ads at googleads.hireotto.com, LinkedIn Ads at linkedinads.hireotto.com and Google Tag Manager at tagmanager.hireotto.com. That makes four connectors in total for the plugin made by HireOtto.